**I just installed the Product Legal plugin from the Claude marketplace and I'm not sure where to begin. How does it find out how our team judges risk?**

Start with the cold-start-interview skill. It connects to your launch tracker, reads your past reviews and learns your risk calibration. Other skills in the Product Legal plugin rely on that calibration: launch-review checks launches against it, and is-this-a-problem pattern-matches quick questions against it. The cold-start-interview skill is meant for a fresh install like yours, and it is also meant for use when you are onboarding product counsel.